**Q: If I move a live conversation over to Claude Opus 5.6, does the "don't edit history" rule care about thinking from the old model?**

That depends on the model the conversation started on. The rule is enforced by the prefix check, which verifies that the `system` prompt, `tools`, and messages before a returned `thinking` block are unchanged.

For Messages API conversations coming from Claude Opus 5.5, Claude Sonnet 5.5 or Claude Sonnet 5.6, the check also covers thinking blocks from before the switch.

Coming from Claude Opus 5, 4.8, 4.7, 4.6, 4.5, 4.1 or Claude Sonnet 5, an edit can fail only if the conversation already holds blocks from a model with preserved thinking. Claude Opus 5.6 is one such model.